# Release Runbook: Shipping a Slimmer System Prompt on the Claude API

Use this runbook when a release moves text out of `system` or definitions out of `tools` while long conversations are still running.

**1. Classify the change correctly.** New conversations simply start with the new prompt. A conversation already in flight sees different bytes at the front of its next request, and that counts as an edit.

**2. Find out whether your model runs the preserved-thinking check.** On such models every thinking block is bound to the conversation that generated it. Altering `system`, `tools` or an earlier message invalidates that reasoning in addition to restarting the prompt cache. Model coverage and failure behavior shift between releases, so look them up in Anthropic's current Preserved thinking documentation. Releases touching only `cache_control` markers, `effort`, `max_tokens` or `tool_choice` fall outside this check.

**3. Pin bytes per conversation.** Store the `system` and `tools` each conversation began with and keep sending exactly those. Route the new version to new conversations only.

**4. If pinning is impossible, announce the impact.** Each in-flight conversation pays one cold cache miss. Where the check is enforced, its requests are rejected until its thinking blocks are dropped.

**5. Decide on dropping deliberately.** Rejection is the default. Opting into dropping uses a request field, and both that field and the response's list of dropped blocks require a beta header. Dropped blocks are not billed, yet the model may think again to rebuild them, so budget for possibly higher session cost.

**6. Confirm from usage after the deploy.** Any prompt-assembly change calls for a fresh look at the meters, since reading the diff proves nothing. In a warmed-up loop, `cache_read_input_tokens` should far exceed `input_tokens`, and `cache_creation_input_tokens` should be about one turn in size.